`"summarized"` is a value of `display`, the setting inside `thinking` that decides how much of Claude's reasoning a Claude API response shows. It returns a summary you can read, which helps locate the point where Claude misread a prompt. Send the same request again with this value:

```json
"thinking": {
  "type": "adaptive",
  "display": "summarized"
}
```

The example uses adaptive thinking. Claude Opus 5.6 and Claude Sonnet 5.6 can still return an empty thinking block with `"summarized"`, even in a response that ends normally.